Not every message in a local session transcript came from the user side or the assistant. Retrieve local session messages, in the Compliance API, inserts its own messages to flag three things: a `system` field that was set but is hidden, earlier turns re-sent as history that were withheld, and prompt history that differs from what was captured. Each such message states its cause in its text and has provenance type `synthetic_marker`. A reported history mismatch may stem from routine request or client processing and need not mean the client modified anything.